Five tools with names ending in "profile" and one ending in "map" make up the "build" group that Claude can use for Global Burden of Disease data. The map tool is `build_choropleth_map`. The profile tools are `build_location_profile`, `build_location_children_profile`, `build_disease_profile`, `build_disease_children_profile` and `build_risk_outcome_profile`. Listed with them are `define_term` and `check_profile_cache`. All eight appear on the Claude marketplace page for IHME GBD, the connector for the Institute for Health Metrics and Evaluation's study.